**Which message ID goes in `previous_message_id`: the conversation's first one?**

*I save the first response's ID and send it with every later request. Is that right?*

No, send the most recent one. Cache diagnostics on the Claude API compares a new request with an earlier one to find where the prompt prefix diverged, and in a multi-turn conversation the ID moves forward on every turn. The opening request passes `null`, which opts in when there is nothing to compare yet. Each later request passes the `id` of the response just before it.

| Turn | `diagnostics.previous_message_id` |
| --- | --- |
| 1 | `null` |
| 2 | `id` of response 1 |
| 3 | `id` of response 2 |

Keep the `diagnostics` object on every turn, because the API stores a fingerprint only for requests that include it.